It is the end of a busy fortnight, and Rafael, a freelance web developer with several clients, wants to look back over it. He wonders which projects took the most sessions, which files he kept returning to, and what was learned along the way.

The `cognee-digest` component of the Cognee Memory plugin for Claude Code produces this kind of review. It creates a multi-day digest of the user's own coding-agent sessions, with three kinds of content:

- sessions per day and project
- most-edited files
- every lesson Cognee distilled into the knowledge graph in that window

Each of Rafael's questions maps to one item on that list. Two limits define the scope: the digest covers the user's own sessions, and the lessons it reports are those from the window of days the digest spans.